**Q: When did Claude Fable 5.2 get Fast mode?**

Anthropic announced on November 9, 2026, that Fast mode was available for Claude Fable 5.2. The announcement appeared in the claude.com changelog under the title "Fast mode is now available for Claude Fable 5.2." Fast mode is an option that runs the same Claude Fable 5.2 model with a faster setup, raising output speed by up to 2.5 times. At that announcement, Anthropic listed the price as $16 per million input tokens and $80 per million output tokens, and named two ways to turn it on: a setting on a Messages API request and the `/fast` command in Claude Code 2.1.321 or later.